**Q: So my MCP tunnel's page in claude.ai says "Beta token", but I don't see a Beta badge anywhere. That means I'm fine to treat it as a regular tunnel, right?**

No, **Beta token** is enough on its own to mark it as a research preview tunnel. An MCP tunnel in claude.ai is a research preview tunnel when any one of these is true of its page:

- It shows a **Beta** badge.
- It shows **Beta token**.
- It has no **Connect tokens** section.

The missing badge doesn't rule anything out, because only one sign has to be present. Since you already have a research preview tunnel, read the "Upgrading from research preview" guidance first, before you deploy a Claude Enterprise release of the tunnel stack such as 3.0.0.